**Recovering a GKE cluster stuck with `v1alpha1` recorded**

Recovery for self-hosted Claude Managed Agents sandboxes on GKE 1.37.2-gke.1325000, where an Agent Sandbox type still records `v1alpha1`, depends on earlier work. Was every Agent Sandbox object given the empty merge patch (`-p '{}'`) while the cluster ran 1.36.3-gke.1767000 or a later 1.36 version? If not, contact Google Cloud support before changing anything in the stored versions, since doing so could make all objects of an affected type unreadable. If so, GKE retries roughly every minute after the fix, finishing when only `v1beta1` shows in `kubectl api-versions`. That fix is the `storedVersions` patch:

```sh
for type in sandboxes.agents.x-k8s.io sandboxclaims.extensions.agents.x-k8s.io sandboxtemplates.extensions.agents.x-k8s.io sandboxwarmpools.extensions.agents.x-k8s.io; do
  kubectl patch crd "$type" --subresource=status --type=merge -p '{"status":{"storedVersions":["v1beta1"]}}'
done
```